At month end, a translation agency's owner expects her connected Zoho Books account to supply a profit and loss report. She is asked to export one instead and suspects a fault.

Nothing is broken. According to the connector map of Anthropic's Small Business plugin, the Zoho Books connector holds invoices, estimates, sales orders, expenses, purchase orders, customer payments, bank and cash account balances, contacts with a 1099 flag and the organisation record. It has no bill object, no bank-transaction feed, no journals and no report endpoints (P&L, cash flow, aging). A skill that needs those asks for the export and says so. The map describes two other ledgers more briefly: NetSuite is a full ledger via reports and SuiteQL, and QuickBooks is a full ledger with report traps documented in the shared file `quickbooks-report-traps.md`.